Reco is the name of a plugin that appears in the Claude plugin marketplace on claude.com. Its listing page, at https://claude.com/marketplace/plugins/reco, shows the label "Anthropic verified" next to the plugin's name. The same Reco listing also includes a "Plugin source" entry with a "View source" link.